`anthropic.APIStatusError` in the Claude API Python SDK catches non-2xx HTTP responses, and its `type` attribute holds the API error type string. One `except` clause can therefore route errors by name: `"rate_limit_error"` goes to rate-limit handling and `"overloaded_error"` goes to overload handling.

```python
try:
    msg = client.messages.create(...)
except anthropic.APIStatusError as e:
    if e.type == "rate_limit_error":
        ...  # handle rate limiting
    elif e.type == "overloaded_error":
        ...  # handle overload
```